# `answer_question`, the span your own code contributes

`answer_question` is the root span in an example OpenTelemetry trace of an app that uses the Messages tool runner, the Anthropic SDK helper that runs your tools and returns their results to Claude. A span is one step in a trace, and your application starts this one itself. Two other sources fill in the rest. With SDK tracing set up, the SDK adds `anthropic.messages.tool_runner`, `anthropic.custom_tool_use`, and a client span per request. The Claude API supplies each request's server span and the spans nested beneath it.